**How to tune a practice profile in the product-legal plugin**

The Product Counsel Plugin (`product-legal`) in Anthropic's claude-for-legal repository keeps its settings in a practice profile, a plain-text file at `~/.claude/plugins/config/claude-for-legal/product-legal/CLAUDE.md`. The plugin's `cold-start-interview` skill writes that file and then has Claude close with a note headed "Your practice profile learns." The note says the profile improves as you use the plugins, and it describes how to make changes.

1. **Start from the output that bothered you.** According to the note, a skill output that feels off usually points to a position in the profile that needs tuning, and the output will tell you which position it is.

2. **Ask for the change in ordinary words.** You can say "update my playbook to prefer X" or "change my escalation threshold to Y", and the relevant skill writes the change for you.

3. **Re-interview a single part.** To go back through one part of the profile without repeating the whole interview, run the command below, replacing `<section>` with the part to revisit.

```
/cold-start-interview --redo <section>
```

4. **Edit the file yourself.** The config file can also be opened and changed directly.

The note sets expectations about time as well: "Ten minutes of setup gets you a working profile. A month of use gets you one that reads like you wrote it yourself."